**One of my Claude Desktop servers is called "Team Notes" and Claude Code refused it during import. I assumed anything that works in Desktop would work in Code too?**

The two apps have different naming rules. An MCP server name added through a `claude mcp` command in Claude Code may contain only letters, numbers, hyphens, and underscores. Claude Desktop has no such restriction, so it accepted the space in "Team Notes", but `claude mcp add-from-claude-desktop` can't import a name containing that character or any other outside the allowed set.

The rest of your import isn't lost. The command reports each name it rejects, skips those servers, and still imports the other servers you selected. Run `claude mcp list` to see which ones arrived. The import itself is available on macOS and WSL only.